**Design note: where links may appear in MCP elicitation**

Elicitation in the Model Context Protocol (MCP) 2026-07-28 specification has two modes. Form mode collects structured data against a JSON schema inside the client. URL mode sends the user to an external address. The rules on links are split between servers and clients, and the server rules exist so that clients know when to present a URL and can apply their own rules consistently.

**One place for a clickable link.** Clients SHOULD NOT render URLs as clickable in any field of an elicitation request, with a single exception: the `url` field of a URL mode request. Servers mirror this. They SHOULD NOT place URLs meant for clicking in any field of a form mode request.

**The exception has conditions.** The `url` field remains subject to the consent and safe-opening rules. Three of them govern the time before a page loads. The user MUST see the complete URL before agreeing. Opening MUST NOT happen without explicit consent. The client also MUST NOT automatically fetch the URL or its metadata in advance.

**Help with reading the address.** The purpose of careful URL handling is to keep users from unknowingly clicking malicious links. Clients therefore SHOULD make the domain stand out, which mitigates subdomain spoofing, and SHOULD attach warnings to ambiguous or suspicious URIs, for instance those containing Punycode.

**Scheme.** For non-development environments, servers SHOULD supply HTTPS URLs. The address in the specification's non-normative example, `https://mcp.example.com/connect?...`, follows this recommendation.